Members of Anthropic's Claude Community Ambassadors program, who lead the Claude community in their cities, get access to pre-release features and to Builders Council sessions. They also carry their community's perspective to Anthropic's product teams. Anthropic presents this access, under the heading "Shape the product," as a way for Ambassadors to influence what gets built.